Every morning, the coding agent working on a podcast-hosting backend spends its first stretch crawling through the repository and reopening a database choice that was settled days ago. The developer is tired of pasting in a recap by hand.

The multisession software development pattern for the memory tool on Claude Platform addresses this. The memory tool keeps files under `/memories` that persist between sessions. In the pattern, a first session creates a progress log, a feature checklist and a reference to any startup script. Each later session opens by reading those files, which restores project state without re-exploring the code base or retracing earlier decisions. Before it ends, the session updates the progress log with what was completed and what remains, giving the next one an accurate starting point. For the podcast backend, that entry might list uploads as finished and RSS feeds as remaining.